Iterating over `domains.list` in the Python SDK visits every domain entry (host allow or block rule) in a Claude Tag Bundle, newest first, and loads further pages automatically. `domains.retrieve` then reads a single entry from its `apr_` ID plus `bundle_id`. Both belong to the Claude Tag API, a beta for Claude Enterprise organizations only.

```python
client = anthropic.Anthropic()

for domain in client.beta.organization.claude_tag.bundles.domains.list(
    "capp_011CZkZjLP1cWxj5EtMmdgbq"
):
    print(domain.id, domain.match.hosts)

domain = client.beta.organization.claude_tag.bundles.domains.retrieve(
    "apr_01Tk7mWb4XcQ9dF2yLs8Vn3e",
    bundle_id="capp_011CZkZjLP1cWxj5EtMmdgbq",
)
```